**Am I right that the files clinical-trial-forecast saves on my disk aren't encrypted?**

Yes, that's correct. The scripts of the clinical-trial-forecast skill, which Anthropic publishes in its anthropics/life-sciences GitHub repository, write plain, unencrypted files to your run folder. The run folder is the directory you set up for a single trial, such as `~/trial-forecast`, and grant to Claude Science when the app asks for it. The finished results land in `outputs/deliverables/` inside it, including `forecast_summary.json` with the probability of success and `forecast_report.md` with the report. The skill's README states this point in its safety and privacy notes on where your data goes.